Some context belongs to one project and not to all your work in Claude Cowork. When you select a local folder on desktop, Cowork can pick up project-specific context through folder instructions. Expect that text to change at times without your editing it, since Claude is able to update folder instructions by itself while a session is running. For guidance that should apply across every Cowork session, such as tone or role background, use Global instructions instead.